**Q: XO Medtech plugin for Claude: what's the connector called, and where does it connect?**

The connector is named Xo, and it connects to `mcp.xomedtech.com`. It is the one connector that the XO Medtech listing in the Claude marketplace shows among the plugin's contents. Note that the connector's name, Xo, is shorter than the plugin's name, XO Medtech.

Xo ships alongside the plugin's five skills, which cover planning outreach, drafting in your voice, running the daily to-do list, sending approved contacts to your CRM and checking the health of your XO Medtech campaigns.